**How to delegate to subagents in Claude Code**

These steps draw on "Using Claude Code: session management and 1M context," published by Anthropic on April 15, 2026. Its author, Thariq Shihipar, works on Claude Code as a member of Anthropic's technical staff. The guide also announced the release of `/usage`, a slash command for understanding Claude Code usage, which was informed by customer conversations showing wide variance in session habits, especially after the 1 million context update.

**1. Know what a subagent does.** When Claude spawns one through the Agent tool, it receives a fresh context window of its own. It works as much as it needs to, synthesizes the results, and sends only a final report back to the parent.

**2. Consider the cost of context.** The guide says using context has a slight impact on performance, called context rot: as context grows, attention spreads across more tokens and old, irrelevant content distracts from the task at hand. A subagent keeps intermediate tool noise in the child's context.

**3. Apply Anthropic's test.** The question is: "will I need this tool output again, or just the conclusion?" Subagents tend to work well when it is known in advance that the work will generate plenty of output that won't be needed again, as with codebase search, verification or doc writing.

**4. Ask explicitly when useful.** Claude Code calls subagents automatically, but a user can request one:

```
Spin up a subagent to verify the result of this work based on the following spec file
```

```
Spin off a subagent to read through this other codebase and summarize how it implemented the auth flow, then implement it yourself in the same way
```

```
Spin off a subagent to write the docs on this feature based on my git changes
```